On a spare office computer, a cron job wakes each Friday, starts a session, sends "compile the volunteer roster", and loops until a food bank's agent finishes. The developer would like to retire that machine.

For a scheduled Claude Managed Agent, the fit is a deployment, and a deployment is part of setup rather than runtime. One route is to write `deployments/roster.md` and add it to the same `ant apply` command as the other files:

```sh
ant apply agents/roster.md environments/roster.yaml deployments/roster.md
```

The other is the SDK's `deployments.create()`, called with `schedule`, `initial_events` and `async_tools` after the agent and environment IDs exist. Deployments are newer than the rest of Managed Agents, so the installed SDK should be checked for them first.

With no per-run kickoff message left to send, the session loop in her cron script goes away.